**Q: Published consensus is the number that counts, so I figured Anthropic's earnings-preview skill treats it as the one fixed benchmark. Does it?**

It treats consensus more cautiously than that. The earnings-preview skill in the `anthropics/financial-services` GitHub repository makes two points in its notes. First, consensus estimates change, so a preview should always record where the estimates came from and their date. Second, the skill says that "whisper numbers" from buy-side surveys, meaning surveys of investing firms, are often more relevant than published consensus. Consensus still has a place in the workflow: Claude is told to pull it via web search, and the one-page preview includes a consensus estimates table.